A founder, Arjun, ran a newsletter campaign for his travel-planning connector. A few days later a small tag appeared next to its ranking in the Claude developer portal, and he wants to know what he can honestly tell investors about it.

That is the **Trending** tag. It marks servers in the top 10 by recent growth in the same message-based count used for **Directory rank**: distinct Claude accounts that sent the server any MCP message. That count includes protocol messages such as `initialize` and `tools/list`, plus accounts whose connection attempt never finished authenticating. Trending therefore shows growth in accounts contacting his Claude directory server, not necessarily in accounts calling its tools. For the latter, Arjun should check the **Used a tool** card. These metrics are in beta and computed daily.